A defective blender bought in a clearance sale makes a demanding support test: under the generated Acme Corporation policies, clearance items cannot be returned but are still covered by the warranty if defective. The customer wanted a refund and wanted to know who would pay for return shipping, so both the returns exception and the warranty came into play. Claude had planned for this, calling for a question that draws on several policy sections and contains a wrinkle that keyword matching would miss. The case comes from the sample run of the Claude Cookbook's synthetic test data recipe, which uses `claude-sonnet-5-5`.